Four sticky notes sit unordered on the desk of a brewery-management vendor's DevOps engineer, who must get the company ready to offer customer-controlled storage for Claude traffic on Amazon Bedrock. The goal is to become an Enterprise Frontier Safeguards (EFS) platform, and the notes go in this sequence:

1. Apply: turn on outbound identity federation, run `aws bedrock start-trusted-access-program-account-application`, and finish in the Verification Portal.
2. Wait for Anthropic's approval, which shows as the status `eligible` from `aws bedrock get-trusted-access-program`.
3. Turn off EFS (`anthropic-efs`) and Enterprise Data Controls (`anthropic-edc`) for the AWS account with `aws bedrock put-trusted-access-program-account-enrollment`.
4. Enroll the account in `anthropic-efs-platform` with that same command.

Each of these `aws bedrock` commands takes `--region us-east-1`. Step 3 could also end the account's zero data retention, so an account that has it shouldn't be used.